**Givebutter**

Givebutter is a fundraising and donor management platform for nonprofits. Its listing in the Claude marketplace describes it as "trusted by tens of thousands of nonprofits," which is the listing's own claim about the platform's reach. The company appears in the marketplace because it offers an app that connects a Givebutter account to Claude, letting a team work with its fundraising data by conversation.